**Q: Claude Code says "Fast mode has been disabled by your organization," so my admin must have switched it off, right? She insists it's on. I only use `ANTHROPIC_AUTH_TOKEN` with our gateway.**

Your admin can be right. Behind a gateway, Claude Code can show that message even when the organization has fast mode enabled, and your authentication is one known cause. If you authenticate with `ANTHROPIC_AUTH_TOKEN` alone, meaning no claude.ai login, no API key, and no cached successful availability check, Claude Code never sends the request that asks whether fast mode is available. It simply treats fast mode as disabled by your organization.

To get past it, set `CLAUDE_CODE_SKIP_FAST_MODE_ORG_CHECK=1`, which skips the check entirely. `CLAUDE_CODE_SKIP_FAST_MODE_NETWORK_ERRORS` doesn't apply here.